Preserved thinking needs no opt-in. The feature determines which thinking blocks from earlier turns a Claude model can use when your code sends them back, and it is always on in the Messages API and always on in Managed Agents for a model that has it. Only select models do, including Claude Opus 5.6, Claude Sonnet 5.6, and Claude Haiku 5.5, and the model list differs by platform.